# Questions and answers: bring-your-own-key tenants on the Claude Agent SDK

**Why does it matter which credential a session uses?**
In a self-hosted Claude Agent SDK deployment, Anthropic tokens are typically the dominant expense, larger than container infrastructure by an order of magnitude or more. A minimally provisioned container runs about $0.05 per hour, while a single long session can spend dollars in tokens.

**A tenant supplied its own key. How could a session run on mine?**
It can happen when the tenant's key is empty or only whitespace, or when another credential, `ANTHROPIC_AUTH_TOKEN` for example, ranks higher in authentication precedence (the order in which credentials are chosen).

**What should my code do?**
Reject a blank key before `query()` is called. Then put the tenant's key in the `env` option as `ANTHROPIC_API_KEY`. In TypeScript it belongs after the spread:

```typescript
env: {
  ...process.env,
  ANTHROPIC_API_KEY: tenantKey,
}
```

**Is a valid tenant key enough?**
No. Provider variables such as `CLAUDE_CODE_USE_BEDROCK` override even a valid key, so they must stay out of the container. Your own credentials must stay out as well, and that includes saved logins and credentials in managed settings.

**My proxy injects my API key into requests. Can it stay on?**
Turn that injection off for tenant sessions.

**What else should the proxy do for multiple tenants?**
It should enforce outbound (egress) rules for each tenant separately. Distinct outbound IPs, credentials or domain allowlists keep a compromised tenant from moving data out through the policy granted to a different tenant.